**Q: "Eligible" versus "approved" in EFS. Same thing with two names?**

They are two separate stages. A customer who has a direct agreement with you and appears on Anthropic's Enterprise Frontier Safeguards (EFS) eligibility list is eligible. That lets you mark them, and they have nothing to complete with Anthropic themselves.

Approved comes later and needs work from you. Being on the list grants no EFS approval, so you mark the customer's user profile as eligible and then wait for Anthropic to decide. Anthropic can still decline a customer you marked. A customer who is on the list but whose profile you never marked is eligible and not approved.